Back from a week of leave, Yusuf, an operations analyst, faces a Slack channel where vendor questions, staffing chatter and warehouse problems are all interleaved. Reading in order means jumping between subjects every few messages. His usual workaround is to skim everything and sort the important parts into headings in a notebook.

Claude Tag can do that sorting as part of a one-off recap. In the channel, provided Claude is in it, Yusuf posts:

```text
@Claude summarize what I missed last week, grouped by topic.
```

"Last week" sets the period to cover, and "grouped by topic" asks for the summary to be organized by subject. Claude reads the channel history and posts the recap in the thread where he asked. Because the request names a grouping, the summary comes back in a form that Yusuf can check one subject at a time.